Anthropic's multi-tenant Entra app exists only in the commercial cloud, so a tenant in a sovereign cloud (GCC-High, DoD or 21Vianet) has to register its own Entra app to use the Claude Office add-in. Choosing endpoints usually takes no config: at sign-in the add-in reads the authority host reported by Office, works out the national cloud, and picks the Graph and Entra endpoints that match. The tenant's own app is named in the manifest with `graph_client_id`.